**Q: Does the monday CRM plugin for Claude use some unofficial workaround to reach monday? I assumed a plugin like this would roll its own integration.**

No. According to its Claude marketplace listing, the monday CRM plugin is built on the official monday MCP connector. The plugin supplies the skills, the individual plain-language CRM tasks such as a ranked deal briefing or a bulk data cleanup, and it sits on top of that official connector. The listing also says that each skill writes its result back into monday as a real update, doc, or dashboard. To see how the plugin is put together, use the link to the plugin's source on its marketplace page.